# The `${CLAUDE_PLUGIN_ROOT}` Variable in Plugin Commands

Slash commands bundled in a Claude Code plugin often need other files from the same plugin. For this purpose they have access to `${CLAUDE_PLUGIN_ROOT}`, an environment variable that resolves to the plugin's absolute path. The command-development skill in Anthropic's plugin-dev plugin lists four purposes for it: referencing plugin files portably, executing plugin scripts, loading plugin configuration, and accessing plugin templates.

The variable combines with two pieces of command syntax. With inline bash execution (`!` plus a backticked command) it runs a script, as in this basic example, where `$1` is the first argument:

```markdown
---
description: Analyze using plugin script
allowed-tools: Bash(node:*)
---

Run analysis: !`node ${CLAUDE_PLUGIN_ROOT}/scripts/analyze.js $1`

Review results and report findings.
```

A shell script is run the same way, with ``!`bash ${CLAUDE_PLUGIN_ROOT}/scripts/script.sh` ``. With the `@` prefix, which includes a file's contents, the variable pulls in resources such as `@${CLAUDE_PLUGIN_ROOT}/config/settings.json` or `@${CLAUDE_PLUGIN_ROOT}/templates/report.md`.

The skill gives four reasons to use the variable. It works across all installations, it is portable between systems, it makes hardcoded paths unnecessary, and it is essential for multi-file plugins.

Three plugin command patterns in the skill rest on it. A configuration-based command loads a settings file chosen by an argument, `@${CLAUDE_PLUGIN_ROOT}/config/$1-deploy.json`. A template-based command loads `@${CLAUDE_PLUGIN_ROOT}/templates/docs.md` and generates documentation following the template's structure. A multi-script command runs `build.sh`, `test.sh` and `package.sh` from `${CLAUDE_PLUGIN_ROOT}/scripts/` inline and then reports workflow status. The skill directs readers to `references/plugin-features-reference.md` for detailed patterns.